# Help desk questions: switch models, sign in again, or escalate in Claude for M365?

These answers are for organizations that run the Claude Office add-ins through a cloud provider or an LLM gateway.

**The add-in says "This model requires a data retention setting." What can the user do?**
Choosing a different model in the model menu is one fix. The provider refused the selected model because of the account's data retention setting, so the other fix is to change that setting with the provider. Amazon Bedrock names it the data retention mode, and Vertex AI names it data sharing.

**Outlook shows a model menu, yet the chosen model fails. Is the menu wrong?**
On Foundry direct (a direct connection to Microsoft Foundry) and on gateways with `gateway_api_format: anthropic`, the menu can be present while one selection fails. Such errors have no added sentence about which models Outlook needs and no Learn more link. With several models in the menu, the 404 error ends "or choose another in the model menu." Have the user select another model.

**We deleted a Foundry deployment. Why does Outlook still list it?**
On Foundry direct, the menu holds whatever the add-in discovered at the user's sign-in. The removed deployment disappears only after the user signs in again.

**Should a user log out after a 401 in Outlook?**
Not as a first step. The error starts "Your organization's gateway didn't allow this request (HTTP 401)." or "Your organization's Foundry setup didn't allow this request (HTTP 401)." On some gateways, 401 is the answer when a key or team lacks permission to call the model. A log-out leaves that problem in place and deletes the user's saved Outlook conversations.